**The `kemory` skill**

`kemory` is one of two skills in the Kemory Plugin, a Claude marketplace plugin for persistent cross-session memory. It explains how to use Kemory memory well and sets out four practices. The first is to recall before re-deriving something. The second is to rate the memories that get used. The third is to store durable facts as they happen. The fourth is to write memories so that semantic search, which matches on meaning, can find them again.